# What tfcompat Measures

`tfcompat` lives in `tools/tfcompat` of Anthropic's GitHub repository anthropics/terraform-provider-anthropic. It answers one question about a Terraform provider: does a newer build handle any configuration or state worse than an older build did? The tool is invoked as `tfcompat OLD NEW`, where OLD and NEW are two checkouts of the provider. It builds a provider from each, hosts both offline, generates workspaces, and has Terraform validate and plan the same workspaces under each provider.

## The meaning of "worse"

Outcomes are ranked from worst to best as error > replace > update > no-op. A workspace becomes a finding when NEW's outcome ranks worse than OLD's on that scale, for instance when OLD planned an update and NEW plans a replacement. A second rule covers values: if the two plans differ in a value that was known in OLD's plan, that workspace is also a finding.

## Staying offline

Each provider runs behind a relay, and the relay answers `ConfigureProvider` itself. As a result, nothing reaches the network during a comparison.

## The four stages

Both providers pass through the same stages:

| Stage | What runs |
| --- | --- |
| `validate` | Configurations, plus a reference to every path |
| `fresh` | Plans from no state |
| `live` | Plans over existing state, both unchanged and edited |
| `destroy` | The destroy stage |

A generated workspace can change several values at once. When it does, `tfcompat` splits the workspace until the finding covers a single value.